Embedded sites for custom connectors (connectors that a user adds to Claude by URL) are available to a limited set of organizations, and not in every conversation. Where they aren't available, Claude blocks the origins whatever the user allows, and it usually doesn't ask the user to allow them. The MCP App view opens without the website in its `<iframe>`. Developers should keep a fallback in the view for these conversations.